**Three iterations isn't enough for my long report. Which setting raises that in Claude Managed Agents, and is there a ceiling?**

Three is the default you get when `max_iterations` is omitted. The field belongs on the `user.define_outcome` event, the kickoff that has the harness grade the agent's work against your rubric while the agent revises. You can raise it as far as 20, the highest allowed value. This Python example asks for 5, with `rubric_text` holding your criteria as a string:

```python
client.beta.sessions.events.send(
    session_id=session.id,
    events=[
        {
            "type": "user.define_outcome",
            "description": "Write a competitor-pricing report as report.md",
            "rubric": {"type": "text", "content": rubric_text},
            "max_iterations": 5,
        }
    ],
)
```